Two paths serve Claude Tag bundles, a beta organization resource. On the collection path `/v1/organizations/claude_tag/bundles`, a `POST` produces a `BetaClaudeTagBundle` and a `GET` produces a `Page<BetaClaudeTagBundle>`. Anthropic's Rust SDK names these calls `create(BundleCreateParams)` and `list(BundleListParams)`. On the item path `/v1/organizations/claude_tag/bundles/{bundle_id}`, both `GET` and `POST` give back a `BetaClaudeTagBundle`, through `retrieve(BundleRetrieveParams)` and `update(BundleUpdateParams)` respectively. The four methods are found on `client.beta().organization().claude_tag().bundles()`.

```rust
// params is a BundleListParams; awaiting returns Page<BetaClaudeTagBundle>
client.beta().organization().claude_tag().bundles().list(params).await
```